Claude for M365 has directional size bands for Excel, measured in total used cells across all sheets of a workbook. Under 1 million cells works well. From 1 to 5 million cells the risk is higher, so narrow your requests. Over 5 million cells, use is at your own risk. The risk is that a session ends with a step that never finished, as in an Office crash. It rises steadily, so treat the bands as guides and not as hard limits.